Programmatic tool calling, abbreviated PTC, is a tool use feature of the Claude Platform. With PTC, tools are invoked from code: a script is executed, and the tool calls are made from inside that script. The two ideas to associate with the name are script execution and tool invocation from code.